A code review tool has a collapsible panel labelled "how the reviewer got here". The Go backend calls Claude Opus 5.6 and finds reasoning blocks in the response, yet the panel is blank every time.

The blank text is the default behavior. On Fable 5/5.1/5.2, Mythos 5/5.1/5.2, Opus 4.7+ and Sonnet 5+, the thinking display defaults to omitted. A `ThinkingBlock`, the content item that carries Claude's internal reasoning, therefore arrives with empty text unless the request opts in.

With the Anthropic Go SDK, the opt-in is the `Display` field on the adaptive thinking config (adaptive being the mode where Claude decides how much to think):

```go
adaptive := anthropic.ThinkingConfigAdaptiveParam{Display: anthropic.ThinkingConfigAdaptiveDisplaySummarized}
thinking := anthropic.ThinkingConfigParamUnion{OfAdaptive: &adaptive}
```

Pass that union as `Thinking` in `anthropic.MessageNewParams`. The block's `Thinking` field then has summarized reasoning text for the panel to show.